**Comparing the three views of Claude's connector dashboard**

A connector published in Claude's connector directory comes with a performance dashboard, which Anthropic announced as a public beta on June 8, 2026. The dashboard reports on the connector across Claude products and groups its figures under three headings: Adoption, Health, and Usage by product. Each answers a different question.

| View | Question it addresses | What it shows |
|---|---|---|
| Adoption | How much is the connector used, and where does it stand in the directory? | Active users, total tool calls, and directory rank over time |
| Health | How well is the connector running? | A health score, error rates, and latency, with per-tool error breakdowns |
| Usage by product | Where is the connector used? | Tool calls in Claude, Claude Code, Cowork, and more |

Tool calls appear in two of the views. Adoption gives them as a total, next to the number of active users. Usage by product divides them among the Claude products in which they occur, so a publisher can see calls from Claude Code separately from calls from Cowork or Claude.

Health is the view that covers errors and latency. Besides the health score and the error rates, it breaks errors down per tool, which shows a publisher how errors are spread among the connector's individual tools.

Directory rank, the connector's position in the directory, belongs to the Adoption view and is tracked over time.